Legacy zero data retention (Legacy ZDR) blocks Enterprise Frontier Safeguards (EFS) on a linked workspace, which is a Claude Platform workspace tied to one customer's user profile. EFS can't be turned on while the workspace is on Legacy ZDR. The path forward is to create a new linked workspace for that customer and move their traffic into it.